**Skipped browser actions still need results (Anthropic Python SDK)**

If you write your own loop around `client.beta.messages.create()` with a browser toolset driver in `tools`, two rules apply once an action fails or is refused. The later browser actions in that turn must not run, and each skipped `tool_use` block (`use` here) must still be answered, for example with:

```py
{"type": "tool_result", "tool_use_id": use.id, "toolset_name": use.toolset_name,
 "is_error": True, "content": "Not executed: an earlier action in this turn failed."}
```

Pick out the browser blocks with `b.toolset_name == browser.toolset_name`, where `browser` is your driver instance. The method that answers each block you do run, and reports trouble as an `is_error` result, is `browser.tool_result(tool_use)`.